A backend developer has written an MCP server, a program that exposes tools to Claude Code. One tool returns the full schema of a warehouse database with hundreds of tables, and the result gets truncated, so the later tables go missing.

Claude Code 2.1.91 added a way around this: an override for MCP tool result persistence, given through an annotation in `_meta`:

```
_meta["anthropic/maxResultSizeChars"]
```

The annotation can go up to 500K. Its purpose is to let larger results pass through without truncation, and database schemas are the example the changelog gives. She adds the annotation for her schema tool's result with a size that covers the output. Because the override tops out at 500K, she first confirms that the schema fits under that ceiling.